**Which model can a retry go to after a Claude refusal?**

After a Claude model refuses a request, a developer can resend it to any model at all, as long as the retry includes no credit token. The choice narrows in two cases. One is redeeming fallback credit, which a retry does by carrying that token. The other is naming models in the request's `fallbacks` list. In those two cases Claude Platform accepts only models approved to stand in for the model first requested, which are called its permitted fallback models.